**`claude_code_metrics.core_metrics`**

`claude_code_metrics.core_metrics` (type `AnalyticsCoreCodeMetrics`) holds a user's core Claude Code activity in the response of `GET /v1/organizations/analytics/users`, an endpoint for Claude Enterprise organizations that needs the `read:analytics` scope. Its fields are:

- `commit_count`: commits made via Claude Code
- `pull_request_count`: pull requests created via Claude Code
- `lines_of_code.added_count` and `lines_of_code.removed_count`: lines added and removed
- `distinct_session_count`: distinct Claude Code sessions
- `artifacts_created_count`: artifacts created in Claude Code sessions